**Messaging everyone and silencing audio in a Client View meeting**

To send a chat message to the whole meeting in the Zoom Meeting SDK for Web's full-page Client View, an app sets the recipient `userId` to `0` and calls `ZoomMtg.sendChat`. Audio control comes in two forms on the same `ZoomMtg` object. One participant is silenced by passing that person's `userId` and `mute: true` to `ZoomMtg.mute`, and the whole meeting is silenced by passing `muteAll: true` to `ZoomMtg.muteAll`.

```javascript
// Chat to everyone
ZoomMtg.sendChat({ message: 'Hello!', userId: 0 });

// Mute all, or mute one user
ZoomMtg.muteAll({ muteAll: true });
ZoomMtg.mute({ userId, mute: true });
```